The Rust service behind a recipe-import tool creates a fresh agent definition and a fresh environment every time a user uploads a cookbook. The developer suspects this repetition is unnecessary, and it is.

With Claude Managed Agents (beta, under `client.beta()` in the Rust SDK), agents are persistent: they are created once and referenced by ID. A session points at an existing agent and environment through the builder of `SessionCreateParams`. The two IDs go in before `.build()`. Further settings, including `.async_tools(...)` and `.budget(...)`, are chained onto the value that `.build()` returns.

```rust
use anthropic::types::beta::sessions::{
    BetaManagedAgentsSessionAsyncToolsParams, SessionCreateParams,
};

let params = SessionCreateParams::builder()
    .agent(&agent_id)
    .environment_id(&environment_id)
    .build()
    .async_tools(BetaManagedAgentsSessionAsyncToolsParams::enabled());
let session = client.beta().sessions().create(params).await?;
```

The upload handler now only starts sessions, and `agent_id` and `environment_id` come from a one-time setup step that stored them.